**I trust my main agent's system prompt, so I run it with `bypassPermissions`. Do I need to think about its subagents separately?**

Yes. In the Claude Agent SDK, a subagent inherits `bypassPermissions` from the main session, and your trust in the main agent doesn't automatically carry over. Subagents may run with different system prompts, and their behavior may be less constrained than the main agent's. Inheriting the mode hands them full, autonomous access to the system.

One limit remains in force: the actions that no permission mode auto-approves still aren't auto-approved for the subagent. Setting a tighter mode in the subagent's `AgentDefinition` doesn't help here, because that value is used only under a main session in `default` or `dontAsk` mode.